After a month with Claude Code, a data analyst notices that she approves the same harmless lookups over and over. She would like to approve them in advance, but she has no record of which ones come up most.

The `/less-permission-prompts` skill, added in Claude Code 2.1.111, works that list out from her history. It scans transcripts for common read-only Bash calls and read-only MCP tool calls, and then proposes an allowlist for `.claude/settings.json`. An allowlist names the calls that are permitted, and the one that the skill proposes is prioritized.

```
/less-permission-prompts
```

Two limits define the skill. It looks for calls that only read, and its output is a proposal for the settings file.